**Q: Our batch pipeline sets `output_format` in each request's `params` to get schema-shaped responses from Claude. A colleague says that's the old way. Do we need to change anything?**

Your colleague is right, and you should plan the change. In the Message Batches API (`POST /v1/messages/batches`), the `output_format` parameter inside a request's `params` is deprecated and will be removed in a future release. It supplies a schema that specifies Claude's output format, part of the structured outputs feature. Its replacement is `output_config.format`, meaning the `format` field of the `output_config` parameter, which holds configuration options for the model's output. Move the output format setting for each batched request from `output_format` to `output_config.format`, and use the newer field in any code you write from now on.